Whether a generated app works is the question that Replit's team built a benchmark to score. The benchmark covers vibe-coding and is public. Replit's President & Head of AI, Michele Catasta, discussed it in the Code with Claude session "Evaluating and improving Replit Agent at scale," where Anthropic's Hannah Moran joined him. Its name is ViBench.